**Decision guide: does your Claude Code telemetry need `OTEL_LOG_TOOL_DETAILS=1`?**

This environment variable adds detail to `claude_code.tool_result`, the OpenTelemetry event Claude Code logs when a tool finishes. Start from the question you want answered.

**"What kinds of failure occur?"** The flag isn't needed. `error_type` reports a category like `"ShellError"` or `"Error:ENOENT"` by default.

**"What exactly did the error say?"** Set the flag, since the full message in `error` depends on it.

**"Which skill, subagent type or MCP tool ran?"** Set the flag to get `tool_parameters`, a JSON string. It holds `skill_name` for the Skill tool, `subagent_type` for the Agent or legacy Task tool, and `mcp_server_name` with `mcp_tool_name` for MCP tools. One exception applies: for Claude Desktop's in-process servers in sessions it owns, the MCP pair is sent without the flag.

**"Which shell commands ran?"** Set the flag. The Bash tool reports `bash_command`, `full_command`, `timeout`, `description` and `dangerouslyDisableSandbox`. The desktop app's workspace Bash tool shares the name `Bash` but supplies just the first three.

**"Which commits were made?"** Set the flag and run v2.1.269 or later. A successful `git commit` through Bash or PowerShell yields `vcs.ref.head.revision` (SHA), `vcs.ref.head.name` (branch) and `vcs.ref.head.type` (`branch`); the last two are dropped on a detached HEAD.

**"What were the complete arguments?"** The flag gets only partway. `tool_input` holds serialized arguments, MCP tools included, but it truncates values over 512 characters, deep nesting and large collections, with a total bound near 4 K characters. On v2.1.332 or later, the `message` argument of `SendUserMessage` and Cowork's `mcp__cowork__send_user_message` is replaced by `<N chars; not recorded>` unless response text logging is also on.